**Getting the missed question back**

A game developer named Wren had Claude Code working in a background session on Fable 5.1. It stopped and reported that a confirmation went unanswered and nothing was sent. Wren considered starting the whole task over.

The missed question was the Fable usage-credits consent prompt, which asks mid-session for confirmation that continuing uses usage credits. Claude Code will ask again. Go to where the session runs, either the terminal or the application hosting it, send another prompt, and answer the consent prompt when it reappears. Because Wren's session runs in the background, the first step is attaching to it from the agents view.

Someone away from the desk has one more route. With Remote Control connected to a terminal session, you can reply from your device and answer the prompt if it appears there.